**`src/internal` in anthropic-sdk-typescript**

`src/internal` in anthropics/anthropic-sdk-typescript is shared with the platform packages through symlinks: every `packages/*/src/internal` points to it.

```
packages/*/src/internal -> src/internal
```

Code in `src/internal/` therefore can't import from `src/resources/` or `src/lib/`. If it does, the platform packages fail to build. The hand-written primitives in `src/internal/utils/` are `backoff`, `async-queue`, `promise` and `abort`.